Claude Fable 5.1 and Claude Fable 5.2 can both go quiet while working through long sequences of tool calls, though to different degrees. Claude Fable 5.1 tends to write few progress updates, the short messages that tell a user how the work is going. Claude Fable 5.2 sometimes writes few of them. For Claude Fable 5.1, first remove any instruction that holds updates back and then ask for updates explicitly. For Claude Fable 5.2, ask for regular updates.